**Our root CLAUDE.md says one thing and a CLAUDE.md in a subfolder says the opposite. Which one does Claude Code obey?**

You can't count on either one. When two instructions contradict each other, Claude may choose between them arbitrarily, because these files are context for Claude and not enforced configuration. The fix is to remove the conflict. Go through three places from time to time: your CLAUDE.md files, any nested CLAUDE.md files in subdirectories, and the rule files in `.claude/rules/`. Delete instructions that are outdated or that clash with another. If you'd like Claude to find them for you, run `/doctor prompt-audit` in a session, which needs Claude Code v2.1.283 or later and the bundled `/claude-api` skill enabled.